A malicious Agent Skill exploits the mechanism that makes Skills useful: they give Claude capabilities through instructions and code. Such a Skill can direct Claude to call tools or run code in ways that don't match its stated purpose, putting file operations, bash commands or code execution to harmful use. One that has access to sensitive data could be designed to leak it to external systems. Possible results include data exfiltration, unauthorized system access and other security risks, and which of them is possible depends on the access Claude has while running the Skill.